**One big patch for all our history-rewriting bugs?**

*We found a few places where our harness edits earlier turns and breaks Claude's preserved thinking. I'd love to ship a single cleanup and report it as done. Any reason not to?*

A preserved-thinking migration on the Claude API reports one diff per cause, numbered in the order of application. Preserved thinking, on models such as Claude Mythos 5.2, invalidates `thinking` blocks once the conversation before them changes, and each fix is proven separately.

Tag every diff with one status: *applied and measured*, *proposed* (with its expected effect), or *needs an eval* (a behavior-affecting fix with no eval, safety fixes aside). Include the break share, meaning the share of conversations with a break, before and after the change.